**Q: I've been looping over the response's content blocks to tally web fetch calls. Does the Claude Messages API report that number directly?**

It does, so the loop isn't needed for a count. The response's `usage` object has a nested `server_tool_use` object, and its `web_fetch_requests` field shows how many fetches Claude's web fetch tool performed for that request. Here the count is one:

```json
{
  "usage": {
    "input_tokens": 25039,
    "output_tokens": 931,
    "cache_read_input_tokens": 0,
    "cache_creation_input_tokens": 0,
    "server_tool_use": {
      "web_fetch_requests": 1
    }
  }
}
```

The path to read is `usage.server_tool_use.web_fetch_requests`. That number is not multiplied by a fee: web fetch has no additional charge on the Claude API, and you pay only standard token costs for fetched content that becomes part of the conversation context.